**Semicolon-separated CSV files and TRES Finance contacts**

Excel exports made under a European locale often separate values with semicolons. Read as comma-delimited, such a file yields a header row in which the expected contact columns cannot be found. That missing-columns condition is the signal for a retry with a semicolon delimiter in tres-import-contacts, the skill from the TRES Finance plugin for Claude Code that loads address labels into TRES. Comma is always its first attempt.